"Do these repair steps even cover our install?" asks an engineer at a wholesale bakery, whose ordering assistant reaches internal tools through a connection set up as an early trial. Its page in claude.ai looks different from what a colleague described.

The install is a Claude Enterprise MCP tunnel, and its page shows whether it is a research preview tunnel. Any one of these signs marks it as one:

- The page shows a **Beta** badge.
- The page shows **Beta token**.
- The page has no **Connect tokens** section.

For a research preview tunnel, the setup repair instructions apply only on release 3.0.0 or later, so the engineer checks the release next. If the bakery runs an earlier release, the engineer either follows the procedure for upgrading from research preview or contacts the company's Anthropic account team.